A front-end developer at a travel company is mocking up an admin page that shows one MCP server's details. She needs realistic field names before the backend is wired up.

The Claude API's Get Connector endpoint, `GET /v1/organizations/connectors/{connector_id}`, supplies them. Its example 200 response contains `id`, `created_at`, `created_by`, `directory_connector`, `enabled`, `installation_source`, `managed_auth`, `name`, `tool_policies`, `type`, `updated_at`, `updated_by` and `url`. For her permissions table, each `tool_policies` entry has a `tool_name` and a `max_permission`:

```json
"tool_policies": [
  {
    "max_permission": "allow",
    "tool_name": "tool_name"
  }
]
```

When the real call replaces the mock, it must send the header `anthropic-beta: ce-connectors-2026-09-16`. The endpoint is part of the Connectors API, which is in beta for Claude Enterprise organizations only and is not available to Claude Platform (Claude Console) organizations or those with HIPAA readiness enabled.